An IT coordinator at a law office took her Claude Desktop laptops off the Enterprise Admin Console back when they ran a release older than 2.37337.0. They have used the MDM profile ever since, so she assumes the upcoming app update is routine.

It needs one preparation. On Claude Desktop 2.37337.0 or later, a device whose profile has no key restricting the deployment mode returns to the console's configuration at its next launch, without asking the user. That applies even to devices that left the console on an earlier release. She should add `disableDeploymentModeChooser` to the profile before the devices update; the profile for returning to MDM or bootstrap delivery sets it to `true`. If some laptops update first, adding the key later still works, and it takes effect at each device's next launch.